**Q: I've built plenty of merger models by hand. What exactly does the merger command in Anthropic's Investment Banking Plugin output, and how do I specify the two parties?**

You describe the deal after the command. The Investment Banking Plugin in the anthropics/financial-services repository defines `/merger-model [deal]`, and its example invocation names the buyer first and then the target:

```
/merger-model Acquirer acquiring Target
```

This generates an accretion/dilution analysis for the M&A (mergers and acquisitions) transaction. It comes with sources and uses, pro forma financials, and sensitivity on two variables: purchase price and synergies.

The repository cautions that models and other outputs are staged for human sign-off, and that nothing in it constitutes investment advice.